Records, deposits, reconciliation and reporting are the four parts of a nonprofit's donation workflow that one Claude marketplace plugin says it brings into a conversation with Claude. The intended users are nonprofits and the finance teams that work for them. That plugin is Chariot, and the claim to cover the entire donation workflow comes from its own listing.